Duplicate callbacks on rejoin are what removing listeners is meant to avoid in a Unity app built on the Zoom Video SDK. Cleanup also means leaving or ending the session and freeing helper/client resources, and any deployment update should be preceded by another look at SDK version compatibility. The partner-built Zoom plugin for Claude groups these items under cleanup and upgrade posture in its Video SDK Unity 5-Minute Preflight Runbook.